After a prompt edit, a museum's audio-guide scriptwriter bot starts every new conversation in a different tone, although the calling code never changed. The developer wants to understand why, and how to hold the kiosk app on a known configuration.

The cause is how the code names the agent when it creates a session in Claude Managed Agents (beta). The `agent` parameter of `client.beta.sessions.create` takes three forms, shown here in Python:

```python
agent="agent_abc123"
agent={"type": "agent", "id": "agent_abc123", "version": 4}
agent={"type": "agent_with_overrides", "id": "agent_abc123",
       "system": "Write for children."}
```

The bare string, which the kiosk used, resolves to the agent's latest version, so new sessions pick up edits. The `agent` object pins a specific `version`, which suits the kiosk. The `agent_with_overrides` object changes chosen fields for that one session only.